**Which activity types should I pull to follow our SSO connection from setup to removal?**

Four types in the Claude Compliance API cover that lifecycle. `org_sso_add_initiated` means the organization's SSO (single sign-on) setup was initiated. `org_sso_connection_activated` and `org_sso_connection_deactivated` record the connection being activated and deactivated, and `org_sso_connection_deleted` records its deletion. Pass them in the `activity_types[]` filter, which cannot be combined with `exclude_activity_types[]`:

```
GET /v1/compliance/activities?activity_types[]=org_sso_add_initiated&activity_types[]=org_sso_connection_activated&activity_types[]=org_sso_connection_deactivated&activity_types[]=org_sso_connection_deleted
```

The results are paginated, and a page can hold fewer than `limit` activities while `has_more` is `true`, so keep paging until `has_more` is `false`.